# A tour of the four example verticals in commerce-agents

The `anthropics/commerce-agents` repository includes four runnable examples, called verticals. Each pairs a storefront, where the shopping agent serves customers, with a portal, where staff use the merchant agent. Every company in them is fictional.

**First stop: `examples/retail/` (ACME).** The storefront uses the built-in components for search, comparison, plans, cart, checkout and memory. Staff in the portal get a digest, staged restocks and listing fixes, and an analysis delegate that works over a SQL view.

**Second stop: `examples/travel/` (ACME Travel).** Inventory here is bound to dates, and the storefront adds a `present_itinerary` extension. The portal offers an occupancy calendar and rate moves over a date window.

**Third stop: `examples/telecom/` (ACME Mobile).** Customers see account context, a plan matrix and fee disclosures authored by the server. The portal shows plan mix, makes price moves that state the lines affected, and protects regulated fees.

**Fourth stop: `examples/entertainment/` (ACME Tickets).** The storefront handles timed holds, waitlists, transfers, a venue map and all-in fee disclosures. On the portal, staff work with event pacing, hold releases that add real capacity, and price moves that preserve fees.

Each example's README has a `Try` section listing the turns that `scripts/smoke_chat.py` runs, along with single prompts and a description of what a good answer does.

The examples belong to a reference implementation, which Anthropic does not maintain and which accepts no contributions. The code is copyright 2026 Anthropic PBC and is licensed under the Apache License 2.0.